**How do I actually hand a task to an agent running in my self-hosted sandbox? (Python)**

In Claude Managed Agents (beta), work reaches a self-hosted sandbox through a session. With the Python SDK, create a session that names your agent and your self-hosted environment, then send the task as a `user.message` event:

```python
import anthropic

client = anthropic.Anthropic()

session = client.beta.sessions.create(
    agent=agent_id,
    environment_id=environment_id,
)

client.beta.sessions.events.send(
    session.id,
    events=[
        {
            "type": "user.message",
            "content": [
                {
                    "type": "text",
                    "text": "List the files in your working directory.",
                },
            ],
        },
    ],
)
```

Here `agent_id` holds your agent's ID and `environment_id` holds the ID of the `self_hosted` environment. Your environment worker, the process on your infrastructure that serves the environment's queue, claims the session and runs the tool calls locally.